Invalid `x-mcp-header` values trigger rejection of the tool under Model Context Protocol (MCP) proposal SEP-2243 (created 2026-02-04, Final). The annotation names the HTTP header for a tool parameter, and if any value breaks the constraints (for instance by being empty or sitting on a `number` parameter), a client using the Streamable HTTP transport MUST reject that tool definition. Rejecting means excluding the tool from the result of `tools/list`, so one malformed definition does not stop other valid tools from being used. The current MCP specification is authoritative over this historical SEP.